`Beta.Agents.New` is the Anthropic Go SDK method that creates an agent in Claude Managed Agents, and it should stay out of the request path, meaning the code that runs for each incoming request. Agents are persistent and are referenced by ID, so in production the create call belongs in setup. Calling it from application code at all is meant for cases where the agent must be provisioned programmatically. Request-handling code takes the stored agent ID and starts sessions with `Beta.Sessions.New`.